Finding information in a Roam graph can involve looking through pages and blocks, checking daily notes, reading comments or following backlinks, and some questions call for a structured query or a Datalog query over the graph. Claude can do each of these things for a Roam Research user once that user has added the Roam Research connector from the Claude marketplace on claude.com.